Hannah, a freelance translator in the US, remembers sending the government a payment in spring but cannot recall the amount. She worries that this blocks any estimate for the current quarter.

It does not. Before calculating a quarterly estimate, the tax-season-organizer skill in Anthropic's Small Business plugin tells Claude to ask: "How much have you already paid in estimated taxes so far this year?" The answer matters because the skill's quarterly payment formula subtracts payments already made from the year's total liability.

When a user doesn't know, as with Hannah, the skill has Claude note that it will calculate total liability. She can then subtract her payments herself or check the amount with her accountant. The result is prep material for that accountant and is not tax advice.